Before committing changes or creating a pull request, or simply after writing or modifying code, a developer may want a general check against project guidelines: CLAUDE.md compliance, style violations, bugs and code quality issues. The PR Review Toolkit, a plugin in Anthropic's `claude-plugins-official` repository, has specialist agents for comments, tests, error handling, types and simplification, and it hands this broader review to the agent named `code-reviewer`.